**Q: Claude Tag has gone quiet in my thread. Is it stuck?**

Probably not. Quiet from Claude Tag usually means it is working. When the work gets blocked, it usually tells you so in a reply and doesn't just go silent.

Expect a new reply in three situations: Claude has a question for you, it has run into a problem it can't solve alone, or it has finished the work. Pay attention to the first case. When Claude asks a question, it waits for your answer, so check whether there is an unanswered question in the thread and reply to it.